**Three companies already meet every week**

Engineers from three companies have been holding their own weekly session on one Model Context Protocol (MCP) authorization draft. Sofia, who organises it, wants official status, ideally with a Discord channel and a meeting series of its own.

The MCP Authorization Interest Group will not set that up: it does not charter a sub-group, channel or meeting series for each topic. Sofia's session can carry on, since contributors who already meet separately are welcome to continue. They bring their outcomes back to the Auth IG Call as agenda slots. One other route exists. When a deliverable genuinely needs its own decision rights, a separate Working Group can be proposed through the standard process. That path is the exception and not the default, so Sofia's normal step is to request a slot.